The architecture transformation sample scenario in Anthropic's Code Modernization Playbook concerns an unnamed financial services firm. The firm used Claude Code to decompose its monolithic trading system into microservices. In the scenario, Claude Code analyzed millions of lines of code to identify natural service boundaries around order management, risk calculation and settlement processing.